**Lingering access after a pause: Git, egress gateway, worker token**

Git transfers, the egress gateway and the worker's token each outlast a pause on a self-hosted Claude Managed Agents server, for different lengths of time:

- Git transfers through the server end within about 10 seconds.
- The egress gateway can send credentials for 1 minute and keep connections for 2 minutes.
- The worker's token can write to memory stores for up to an hour, even at `paused`.

Stopping the sandbox ends the Git and gateway traffic sooner. Memory stores call for all the steps to stop the sandbox plus an audit of memory changes.